**Project requirements changed between two user turns. Do I have to restart my Managed Agents session to give the agent updated standing instructions?**

A restart isn't needed if adding instructions is enough. The configured `system` field, the system prompt that a Claude Managed Agents session starts with, is fixed once the session exists and can't be edited. You can, however, send a `system.message` event between turns, which appends system-level context to the session.

The event adds to what is already there, and the configured `system` field keeps its original text. If you need a session whose system prompt is different from the agent's, set `system` through `agent_with_overrides` when you create the session.